`/v1/skills/{id}/versions` names the collection of versions that belong to a single skill in the Claude Platform Skills API. The skill is selected by `{id}`, and the path ends without naming any version.

| Method | Operation | Effect |
|---|---|---|
| `POST` | Create Version | Adds a version to the skill |
| `GET` | List Versions | Lists the skill's versions |

Fetching or deleting an individual version takes the longer path, `/v1/skills/{id}/versions/{version}`.